**Delegation instructions for Claude Opus 5 are not limits**

A delegation instruction is prompt text that guides when Claude Opus 5 uses subagents in the Claude Agent SDK. It comes either from the line Claude Code adds under the `claude_code` preset or from the Opus 5 prompting guide. Both versions only steer Claude, so the depth, concurrency and spend limits should be set alongside them. Claude Code enforces those limits however Claude decides to delegate. Use TypeScript SDK v0.3.219, Python SDK v0.2.127 or later before relying on them.

```typescript
const options = {
  allowedTools: ["Read", "Grep", "Glob", "Agent"],
  env: {
    ...process.env,
    CLAUDE_CODE_MAX_SUBAGENT_SPAWN_DEPTH: "1",
    CLAUDE_CODE_MAX_CONCURRENT_SUBAGENTS: "5",
  },
  maxBudgetUsd: 5,
};
```